**Carry-forward after the full eval**

Carry-forward selects which configurations continue once a Claude model x effort x thinking sweep has run its full eval. It keeps the best configuration within the cost limit per task. It also keeps the best at no more than today's cost, where that is a different one. Finally, every configuration tied with either of them continues; a tie means the chosen test for a difference in seconds can't separate the two. The outcome may be several configurations.